The `closed` mode is the default value of `egress.mode` in `cma-values.yaml`, the values file for the sandboxes Helm chart of self-hosted Claude Managed Agents on Kubernetes. A sandbox is the pod where an agent's shell and file tools run. In this mode it can talk to your Managed Agents servers and to the dispatcher that assigns sandbox pods to sessions, but it gets no DNS server. Commands such as `pip install` and `curl` to a website therefore fail. Choose it for agents whose commands need no network.